`claude.ai`, `api.anthropic.com`, and `downloads.claude.ai` are the three hosts that the HIPAA setup for Cowork (local mode) depends on. Cowork (local mode) means local Cowork sessions in Claude Desktop, and the HIPAA configuration is a Claude Enterprise organization setting. These three come from a longer list, the Claude Desktop network access requirements, and administrators allow the Anthropic hosts on that list through their proxy and firewall. Claude Desktop reaches the hosts over HTTPS on port 443.